**Models on which no account is exempt from the "bound to a different conversation" 400**

No account gets an exemption when it edits conversation history and resends older thinking blocks to Claude Opus 5.6, Claude Sonnet 5.6, Claude Fable 5.2 or Claude Mythos 5.2. For Claude Mythos 5.1, the all-accounts rule depends on the platform and holds on Foundry, Vertex and the Claude API. A change to the tool list, the system prompt or a prior message leads to a 400 saying that the block "is bound to a different conversation". Claude Platform calls this enforcement the history-editing check, also known as the preserved thinking check.